An invoice-reconciliation agent works through hundreds of vendor statements per run. Once its history has been boiled down to a summary, the developer wants to put the house rules for ledger entries back in front of Claude before it writes anything else.

Threshold compaction, a beta of the Claude Messages API that summarizes older context when input tokens reach a set threshold, has a switch for this. `pause_after_compaction` is a boolean on the `compact_20260112` edit. Left at its default of `false`, the API summarizes and goes straight on to the response. Set to `true`, it stops after the summary, so the application can add instruction messages or recent turns.

```python
betas=["compact-2026-01-12"],
context_management={
    "edits": [{"type": "compact_20260112", "pause_after_compaction": True}]
},
```

The pause also happens when no summary was written. The `compaction` block's `content` is then `None` in Python, and the original messages must be kept.